# Troubleshooting: Claude isn't using the new Google connector in a Claude Tag thread

**Symptom.** An admin has added the Google Drive, Google Calendar, or Gmail connector under **Organization settings > Claude Tag > Claude's connectors**. A team member asks Claude a question in a channel thread, and Claude doesn't draw on the Google service.

**Check the age of the thread.** Threads in Claude Tag get the connector differently depending on when they began. A new thread, in a channel where the connector is on, picks it up by itself and needs nothing further. A thread that was already running is handled another way: ask Claude to use the service by name.

```text
@Claude use Google Drive to find the launch checklist
```

If the conversation doesn't have to continue in the old thread, starting a new one also works.

**Check that the connector is live in this channel.** Open a new thread and send:

```text
@Claude what can you access from this channel?
```

A live connector shows up in Claude's answer as Google Drive, Google Calendar, or Gmail. The connector only applies in channels where it is on, so run the check in the channel that has the problem.

**Check what the Google identity can see.** With Google sign-in, the connector's reach equals the reach of the signed-in account. A dedicated account starts with no access until the needed folders and calendars are shared with it.

**Check for a 502.** On the service-account route, Google refuses the token request when the domain-wide delegation entry lacks one of the requested scopes. Claude then reports HTTP 502 with a reason starting `injection failed ("<connection name>")`. Add the missing scope to the delegation entry in the Google Admin console.